Four artifacts should come out of the work of delivering a Zoom Video SDK product on Android, iOS, macOS, and Unity. Authentication and tokens get one contract spec that the platforms share. Session lifecycle is documented separately for each platform. Upgrades get a runbook that includes a rollback plan, and known incompatibilities are recorded in a matrix. These items make up the output checklist in the Zoom plugin's "Native Video SDK Multi-Platform Delivery" guide, published for Claude in the anthropics/knowledge-work-plugins GitHub repository.